**Why no advisor is running in Claude Code on Claude Platform on AWS**

A Claude Code user on Claude Platform on AWS who updates and sees no advisor at work is seeing the intended behavior, because an advisor runs there only after someone picks one. The choice can be made through the `--advisor` flag, the `advisorModel` setting, or the slash command that Claude Code 2.1.300 added for this platform on October 14, 2026: `/advisor`. Someone who wants the opposite result, with the advisor switched off, uses an environment variable:

```bash
CLAUDE_CODE_DISABLE_ADVISOR_TOOL=1 claude
```